When a turn in Claude Code ends because the API returned an error, the `Stop` hook does not run. To record that failure, notify someone, or trigger recovery steps, attach a hook (a handler that Claude Code executes automatically on an event) to `StopFailure`, which takes the place of `Stop` in this case. Such a handler cannot steer what happens next, because Claude Code ignores its exit code and everything it outputs except `terminalSequence`.